An operations lead at an architecture firm, Tomás, sees two different time limits in his company's Claude Enterprise account: one for chats and one for all data. He wonders which of them decides when his team's recurring jobs disappear.

Anthropic's changelog entry of December 8, 2026 gives the rule for Claude Cowork scheduled task runs on Enterprise plans. Custom data retention covers most of these runs, and a covered run is deleted based on the organization's chat retention period, unless the retention period for all data is shorter, in which case the shorter one applies. If Tomás's firm keeps chats longer than its all-data period, the all-data period governs the runs. If the all-data period is equal or longer, the chat period governs them.